Your real MCP servers may not be ready when you want to test a Helm install of Claude Platform MCP tunnels (research preview). A small stand-in fills the gap. Create its namespace first:

```bash
kubectl create namespace mcp-tunnel --dry-run=client -o yaml | kubectl apply -f -
```

Next, pipe three manifests into `kubectl -n mcp-tunnel apply -f -`: a ConfigMap holding the server code, a Deployment with one replica, and a Service exposing port 9000. Finally, point the chart at that Service, which is the sample named `hello-mcp`:

```yaml
gateway:
  config:
    routes:
      echo: http://hello-mcp:9000
```